The digest skill in Anthropic's Enterprise Search plugin tells Claude to identify which MCP sources, meaning the tools linked through the user's MCP settings, are connected before gathering activity. It uses the same approach as the plugin's search command. Six placeholder categories are checked: `~~chat`, `~~email`, `~~cloud storage`, `~~project tracker`, `~~CRM` and `~~knowledge base`. Anyone who finds these placeholders unfamiliar, or needs to see which tools are connected, is pointed to the plugin's CONNECTORS.md file.